Before a monthly partners' meeting, Grace, who co-owns a stationery brand with several online stores, needs two things: a picture of how sales have run over time, and a verdict on whether business is up or down from the last period.

The Windsor.ai for E-commerce plugin for Claude has a command for each. The first is:

```
/store-sales
```

It shows orders, revenue and average order value over time across connected stores, along with the best-selling products. The second is:

```
/compare-store-periods
```

This one sets the current period against the previous one for every connected store, on orders, revenue, average order value and units, and shows what moved most. Both commands work on connected stores, so Grace's shops need to be connected to appear in the results.